**Q: Our leadership is wary of AI vendors getting between us and our customers. If we build a shopping agent on Claude, does Anthropic want to be the store, or run ads in it?**

Anthropic says no. Its Claude for commerce page on claude.com states that "Claude is your intelligence layer, not a storefront or checkout." Anthropic adds that it is not interested in owning catalogs, supply chain, or the last mile. On ads, the company says there is no advertising or paid placement of Claude in any agent a company builds. Anthropic's stated position is that the company building the agent keeps its own relationships.